**Q: Is it always a trade-off in moderation: either you understand what a post means, or you decide fast?**

With the older approaches, it largely is. Traditional machine learning techniques, such as bag-of-words models or simple pattern matching, often have difficulty capturing the tone, intent and context of a post. Human moderators have the opposite profile: they excel at understanding meaning, but they need time to review the content.

Claude addresses both needs when it moderates user-generated content. It combines semantic understanding, meaning a grasp of what the text is actually saying, with the ability to deliver moderation decisions quickly. If your application needs both qualities at once, that is a strong indicator to use Claude instead of a traditional ML or rules-based system.